**Exact identifier for Anthropic's presentation skill**

*Go SDK. What string names the slide-building skill, and can I define it once?*

The skill id is `"pptx"`. In the Anthropic Go SDK you describe it with an `anthropic.SkillParams` value that has three fields: `Type` set to `anthropic.SkillParamsTypeAnthropic`, `SkillID` set to `"pptx"`, and `Version` set to `anthropic.String("latest")`. It goes in a slice:

```go
skills := []anthropic.SkillParams{
    {Type: anthropic.SkillParamsTypeAnthropic, SkillID: "pptx", Version: anthropic.String("latest")},
}
```

Defining it once works well. Pass the slice as `Skills` in `anthropic.ContainerParams` under the request's `Container.OfContainers`, and reuse the same variable in later requests on that container, where it sits beside the container's `ID`. The request also needs a code execution tool in `Tools`, because Agent Skills require one.